How formal or casual should a piece be? How much urgency or enthusiasm does it need? How detailed or accessible should it read? These three questions correspond to formality, energy and technical depth, the dimensions along which tone is adjusted for a given content type and audience. The answers come from the tone-by-context matrix in a company's brand guidelines. Claude is directed to set tone this way by brand-voice-enforcement, a skill in Tribe AI's Brand Voice plugin for Claude Cowork.